# Who fixes it? Sorting Claude Code plugin install refusals by owner

Some plugin refusals in Claude Code can be cleared by the person installing. Others need a change from whoever maintains the marketplace, the catalog that lists the plugin.

## The installer can fix these

**`This plugin uses a source type your Claude Code version does not support`.** The plugin's marketplace entry uses a source type this version can't fetch. Update Claude Code, then retry.

**`"<plugin>" was not installed: it would share its folder with "<other>"`, with `Only one of the two can be installed.`** Two plugin ids resolve to one folder when they match after `.` and `@` become `-`, or, on macOS and Windows, when only capitals differ. The line may instead read `would share its saved data with`. The installed plugin keeps its files. Run the `claude plugin uninstall` command or the `/plugin` uninstall step that the message names, then install again.

## The marketplace side has to fix these

**The same folder conflict, with both ids in one install.** A plugin and a dependency it needs can collide this way, and no install order avoids it. A maintainer of the marketplace listing them must rename one. When two marketplaces are involved, either one's maintainer can.

**`Plugin archive integrity check failed` caused by a bad pin.** The publisher of a zip-distributed plugin checks that the URL serves the intended file, recomputes the digest, and updates `sha256` in the marketplace entry:

```shell
shasum -a 256 my-plugin.zip
```

PowerShell users run `Get-FileHash -Algorithm SHA256 my-plugin.zip`.